Blocking regulated material, screening uploaded files by sensitivity label (a beta capability), archiving transcripts in real time, measuring usage as it happens, and applying in-house rules before the model runs look like five separate projects. A Claude Enterprise organization can build any of them on one mechanism, in which Anthropic sends governed requests to the organization's AI security server and waits for a verdict of allow or deny. Data loss prevention is deployed most often among them. The mechanism is called Inference hooks.